Activity Feed filters in Anthropic's Compliance API come in four kinds. `organization_ids[]` selects by organization and leaves out activities that belong to an account. `actor_ids[]` selects by who or what acted. `activity_types[]` selects among hundreds of distinct activity types. The dotted sub-parameters `created_at.gte`, `created_at.gt`, `created_at.lte`, and `created_at.lt` set a time window. The three parameters ending in `[]` are repeatable and are written once for each value.